**Q: IT emailed to say Claude for Word has been deployed to us through the admin center, but nothing popped up when I opened Word. Isn't it supposed to start on its own?**

There is still an activation step for you. After an admin deploys Claude for Word through the Microsoft 365 Admin Center, each user activates the Claude add-in from a Word menu, and the location depends on the platform:

* On Mac: Tools, Add-ins
* On Windows: Home, Add-ins

Once it is active, sign in and you can start working. If the add-in isn't there at all, tell your admin. Organizations that have disabled "Let users access the Office Store" may find that admin-deployed add-ins don't appear for users, which the admin can work around by deploying the manifest XML file.